**Q: How do I get a Claude Code hook to auto-approve, or rewrite, `tail` commands that Claude runs through the Monitor tool?**

Use a matcher that includes Monitor, such as `Bash|Monitor` or `.*`, or leave the matcher out. Then give the handler either no `if` field or one that names Monitor:

```json
{
  "hooks": {
    "PreToolUse": [
      {
        "matcher": "Bash|Monitor",
        "hooks": [
          {
            "type": "command",
            "if": "Monitor(tail *)",
            "command": "/path/to/approve-tail.sh"
          }
        ]
      }
    ]
  }
}
```

With this setup the hook receives the Monitor call's own input, and both its `allow` decision and its `updatedInput` rewrite apply. The `Monitor(tail *)` condition follows Bash command matching. A plain `Bash` matcher isn't enough: on v2.1.314 or later it runs for Monitor commands, but its `allow` and `updatedInput` have no effect.